**Logged in with `--scope "org:admin"` and now I can't call Claude. I thought admin included everything?**

It doesn't. In the Anthropic CLI, `ant auth login --scope "org:admin"` replaces the OAuth scopes that a login would normally request, so you asked for `org:admin` and nothing else. That scope is meant for organization-administration endpoints, and on its own it can't call Claude.

The flag that adds instead of replacing is `--admin`, available in `ant` 1.39.0 or later. It appends `org:admin` to the scopes the login already requests. Note that scopes persist on the profile: if yours already stores `org:admin` alone, adding `--admin` there won't get your other commands working again. For future admin logins, choose `--admin` when the token must also call Claude, and `--scope "org:admin"` only when that single scope is what you want.